# How to clear GitHub access problems while setting up PR Steward

PR Steward is a Claude Code feature that watches GitHub pull requests in the repositories your Claude organization turns it on for. Setup messages appear on the **Claude Ship** page at https://claude.ai/admin-settings/claude-ship. Three of the problems you can meet there concern GitHub access, and each has a different fix.

## Enable the connector

When the page reads **The GitHub connector is not enabled for your organization.**, open **Organization settings > Connectors** at https://claude.ai/admin-settings/connectors and turn the connector on.

## Make a missing repository appear

Clicking **Add** shows a list of repositories. If the one you want isn't in it:

1. Go to **Organization settings > Git providers** at https://claude.ai/admin-settings/source-control.
2. Install the Claude GitHub App (https://github.com/apps/claude) on your GitHub organization.
3. Include the repository.

## Get past a write access message

A message may say that your GitHub account "cannot push to that repository", or that adding it "needs write access". You have two ways forward:

- Connect a GitHub account that can push to the repository.
- Ask an Owner or Claude Ship admin who can push to add it for you.

## Telling the three apart

| Symptom | What to change |
| :- | :- |
| Message about the GitHub connector | The connector, under **Connectors** |
| Repository absent from the **Add** list | The Claude GitHub App, under **Git providers** |
| Message about pushing or write access | The GitHub account doing the adding |

The Connectors and Git providers pages are easy to confuse. The first holds the GitHub connector, and the second is where you go for a missing repository.